**`claudeCode.systemNotifications`**

`claudeCode.systemNotifications` makes the Claude Code VS Code extension send a notification through your operating system when Claude finishes or needs your answer while you are in another window. It defaults to `false` and requires extension v2.1.354 or later. The **New Look** setting (`claudeCode.newLook`), which switches the design of the chat panel and sessions list, must also be on.